**Exact JSON for rejecting a malformed tool call?**

*Claude API, `claude-opus-5-6`. `get_weather` requested without `location`. Want the message shape.*

Append Claude's response `content` unchanged as an `assistant` message, then add this `user` message:

```json
{
  "role": "user",
  "content": [
    {
      "type": "tool_result",
      "tool_use_id": "toolu_01A09q90qw90lq917835lq9",
      "content": "Error: Missing required 'location' parameter",
      "is_error": true
    }
  ]
}
```

Here `tool_use_id` must be the `id` of the invalid `tool_use` block, `content` says which parameter is absent, and `is_error` marks the call as invalid. The conversation carries on from there, and `claude-opus-5-6` can repeat the call with the missing information filled in. Keep a retry limit in your loop. If this happens during development, the better remedy is to write more-detailed `description` values in your tool definitions and send the request again.